`confluent-cloud-cdc-tableflow` is a skill in the Streaming Skills Plugin, which is listed in the Claude plugin marketplace. It sets up end-to-end Change Data Capture (CDC) pipelines on Confluent Cloud. Each stage has its own tool: Debezium source connectors at the start, Flink for transformation, and Tableflow for data lake integration. JSON_SR and Avro are among the formats that the skill supports.